**A data scientist who can chat but wants to code**

Rafael analyzes trial plots for an agricultural company. He copies scripts between his editor and the Claude chat window, and he'd like to use Claude Code in his terminal instead. His company pays for Claude Enterprise on a usage-based plan, and his seat type is Chat.

That seat doesn't include Claude Code. Usage-based plans have three seat types:

- **Chat:** no Claude Code access
- **Chat + Code:** includes Claude Code
- **Claude Enterprise:** includes Claude Code

Each user who needs Claude Code must have a seat type that includes it, so Rafael's administrator goes to Organization settings > Members in the admin console and makes sure he has one. The administrator should then set spend limits for the organization, groups, or individual members, because spend isn't capped when none are set.